`client.messages.create` is called twice in a client tool round trip with the Anthropic Python SDK, and both calls pass the same `tools`. A client tool runs in the developer's application, so between the calls the code picks the `"tool_use"` block, runs the tool and extends `messages`. The answer is in the second response's `"text"` block. Here `tools` defines `get_weather` and `messages` starts with the user's question:

```python
choice = {"type": "auto", "disable_parallel_tool_use": True}
response = client.messages.create(
    model="claude-opus-5-6", max_tokens=1024,
    tools=tools, tool_choice=choice, messages=messages,
)
tool_use = next(block for block in response.content if block.type == "tool_use")
weather = "15 degrees Celsius, partly cloudy"  # the weather lookup goes here
messages += [
    {"role": "assistant", "content": response.content},
    {"role": "user", "content": [
        {"type": "tool_result", "tool_use_id": tool_use.id, "content": weather}
    ]},
]
followup = client.messages.create(
    model="claude-opus-5-6", max_tokens=1024,
    tools=tools, tool_choice=choice, messages=messages,
)
final_text = next(block for block in followup.content if block.type == "text")
```